**Q: My understanding is that Hume AI thinks each person will want their own AI with a voice they can recognize. Is that a fair reading?**

That's accurate. Anthropic's case study on Hume AI says the company sees personalization as key to building trust as voice AI spreads. Founder Alan Cowen put it directly: "People will need their own personal AIs." He tied the idea to voice and to psychology: "From a psychological perspective, it just makes sense for this to have recognizable voices. You recognize this AI as your personal AI based on its voice, and there's a big psychological impact of that."